**The agent copy as a test bed for a new model**

An agent copy lets you evaluate a new Claude model on Claude Managed Agents (beta) before the original agent is updated. Give the copy the new model, your draft prompts, the model settings you selected (such as `effort`, `speed` or `inference_geo`) and the advisor you chose, an advisor being a second model that the agent consults. Then run your typical tasks on both the original and the copy, and compare results, cost and latency.